A private equity deal going up for approval needs a structured memo for the investment committee (IC), one that brings due diligence findings, financial analysis and deal terms together in a professional IC-ready document. Drafting that memo is the job of ic-memo, a skill in the valuation-reviewer agent plugin of anthropics/financial-services, Anthropic's financial-services repository on GitHub. According to the README of that repository, the result is not investment advice: it is a draft that a qualified professional reviews and that waits for human sign-off.